**Is the citation's index a message number?**

*A citation came back with `search_result_index: 2`. I assumed that meant the third message of the conversation, but that message has no search result in it.*

The number counts search results, not messages. In the Claude Messages API, a `search_result_location` citation identifies its result by position among all `search_result` blocks in the request. Walk the `messages` array from the top, start at 0, and add one for each `search_result` block you meet. Blocks placed directly in a user message and blocks nested in a `tool_result` belong to the same sequence. An index of 2 is therefore the third such block. If the first user turn carries two results and a later tool result carries one, the tool's result is number 2.